`sandbox.enabled` set to `false`, which is also its default, means Claude Code runs Bash commands unsandboxed by default. There is an exception on Linux and WSL2. While the environment variable `CLAUDE_CODE_SUBPROCESS_ENV_SCRUB` is set to `1`, some filesystem limits continue to apply on those platforms even though the sandbox setting is off.